A research operations coordinator has inherited several usability projects and has to report on them by Friday. She wants to see what projects exist, pull numbers, compare them and make a chart, and she is checking whether the TheySaid plugin for Claude offers tools for that. It does. TheySaid runs AI usability tests from the chat, and its project and analysis tools are:

```
list_projects
project_overview
project_stats
project_estimated_duration
cross_project_comparison
channel_breakdown
question_breakdown
get_question
recent_responses
generate_chart
flag_result
insight_video_metadata
```

For her report, `list_projects`, `project_overview` and `project_stats` address the inventory and numbers, `cross_project_comparison` addresses the side-by-side view, and `generate_chart` addresses the chart. `question_breakdown`, `get_question` and `recent_responses` are there when she needs detail at the level of questions and responses.